**Q: The async tools demo for Claude Managed Agents runs fine on my laptop. What has to change before it goes into my real app?**

Two changes are needed. First, swap out the placeholder. The Python tutorial client fakes the work of its `deploy` custom tool with this function:

```python
def run_deploy(tool_input: dict[str, object]) -> str:
    time.sleep(2)
    if "branch" not in tool_input:
        raise ValueError("branch is required")
    return "Deployed to staging."
```

Put your own deployment code in its place. Second, add failure handling. One case to cover is an event stream, opened with `client.beta.sessions.events.stream(session_id)`, that ends early. The demo also skips checking each call's permission outcome, so use it only with tools on `always_allow`, the default for custom tools created through the API. Managed Agents is a beta feature.